**Claude's behavior around Slack guests and partner companies**

A Slack channel sometimes has a guest in it, or is shared with another company. One setting decides what Claude does in both situations, and it has three choices: `restrict`, `channel_only`, and `allow`. Each is written as an object with a `type` field rather than as a bare string. The setting is `guest_policy`, sent inside `settings` through the Claude Tag API (beta, Claude Enterprise plan). As with the other channel settings, a value may be unavailable in a particular channel or organization.

```json
{"settings": {"guest_policy": {"type": "restrict"}}}
```